The owner of a small outerwear shop asks her developer what happens when a brand-new customer talks to the shop's assistant. Nothing has been saved about that person yet, and she wonders whether staff must type in a profile first.

A memory store in Claude Managed Agents can start empty. It is a container of text files mounted into the agent's environment and kept across sessions. In the Claude Cookbook shopping example of April 24, 2026, whose default model is `claude-sonnet-4-6`, a first-time customer mentioned size medium, vegan leather only, a budget usually under $200 and earth tones. The agent checked the store with its bash tool, found nothing, and used its write tool to save those preferences to `/mnt/memory/shopper-preferences/preferences.md`.

That agent had the built-in `agent_toolset_20260401` tools and `read_write` access to the store, and its attachment instructions told it to check and update the store. Memory stores are in public beta, so the API may change.